`/claude-api preserved-thinking-migration`, a subcommand of the `claude-api` skill in Claude Code, finds and fixes history edits that invalidate `thinking` blocks on the Claude API. It adds one comparison when the project has an eval: it compares scores and token usage with dropped `thinking` blocks against scores and token usage without them. This extra comparison depends on an eval existing in your project.